**I'm reviewing a teammate's `runc.yaml` for self-hosted Claude Managed Agents on Kubernetes. What should be in it?**

Compare it with this RuntimeClass, the Kubernetes object that selects the runtime and the nodes for sandbox pods:

```yaml
apiVersion: node.k8s.io/v1
kind: RuntimeClass
metadata:
  name: runc
handler: runc
scheduling:
  nodeSelector:
    cma.anthropic.com/sandbox-node: "true"
  tolerations:
    - key: cma.anthropic.com/sandbox-node
      operator: Equal
      value: "true"
      effect: NoSchedule
```

It gets applied with `kubectl apply -f runc.yaml`. Look hardest at the `scheduling` block and reject the change if it's gone, because without it sandboxes can run beside your other workloads. That matters under `runc`, the standard container runtime, where agents' commands share the node's kernel and a kernel flaw can give an agent control of every pod on the node.